**I'm new to this and would love something nicely typeset at the end. Am I right that the math-olympiad plugin can produce LaTeX or a PDF?**

Yes, with one condition on timing. The math-olympiad plugin, Anthropic's competition math solver for Claude Code, includes a presentation pass, a step that produces clean LaTeX/PDF output. That step comes after verification passes. The order is therefore checking first and typesetting second: a verifier that sees only the clean proof, without the reasoning trace, runs its adversarial checks, and the polished document follows once the proof has passed them. When the plugin has no solution it trusts, it is designed to say "no confident solution" rather than bluff.